**What should I check before shipping tool-result clearing on Opus 5.6?**

*My research agent keeps notes in memory, and I figured it would jot things down once it was told a cleanup was coming.*

Don't count on that signal. With context editing, the Claude API beta (`context-management-2025-06-27`) that prunes stale tool results from the transcript, Claude Opus 5.6 and Claude Sonnet 5.6 get no warning before tool results are cleared. The cleared results are removed and not summarized.

You have two safeguards. One is to test that the model really saves what it needs to memory in time, before the clearing happens. The other is to list the tool in `exclude_tools`, which fits a tool whose results the agent has to keep, such as the one returning your key findings.